Before any request can reach the Claude API from TypeScript, a project needs one shell command and two lines of code. The shell command installs the SDK through npm. The first code line brings in the package's default export, and the second creates a client object from it with no arguments. The package to install and import is `@anthropic-ai/sdk`, and the export is imported as `Anthropic`.

```bash
npm install @anthropic-ai/sdk
```

```typescript
import Anthropic from "@anthropic-ai/sdk";
const client = new Anthropic();
```